"What columns do I need?" asks Kwame, a data engineer at a retail chain who is designing a table to store what each employee role can do in Claude. He needs the shape of one record before he writes the loader.

The List RBAC Role Permissions endpoint of the Claude API, `GET /v1/organizations/rbac_roles/{rbac_role_id}/permissions`, returns `data`, an array of RBACRolePermission objects. Every object has three fields: `type`, the object type, which is always `"rbac_role_permission"`; `action`, the action that the permission grants on the resource; and `resource`, what the permission applies to. One entry looks like this:

```json
{
  "action": "use",
  "resource": {
    "organization_id": "3c4f5e6d-7a8b-49c0-9d1e-2f3a4b5c6d7e",
    "type": "organization"
  },
  "type": "rbac_role_permission"
}
```

Since the outer `type` never varies, Kwame's table stores `action` and `resource`. The RBAC Roles API is open to Claude Enterprise organizations only.